One switch changes every Claude Science chat you have on an Apple silicon Mac from the virtual machine to direct, sandboxed execution, where files are less protected. Before using it, check the requirements: Claude desktop app version 19.9903 or later in general, and on Team and Enterprise plans version 19.28495 or later together with an Owner's permission. From a chat that uses the Mac, select **Compute**, then the Mac, and enable **Run directly on this Mac**.